To review what a financial advisor plans to send to clients, the compliance skill in Anthropic's Claude for Financial Advisors plugin has a written reference that lists red-flag wording, template disclosures, Rule 204-2 recordkeeping duties, broker-dealer rules and a verdict rubric. Because that reference captures the rules only as they stood in July 2026, it asks that high-stakes reviews be checked against current SEC guidance. The file is `sec-compliance-checklist.md`, titled "SEC Compliance Checklist for Client-Facing Content."